Eight warning signs make up the default list checked before a dismissal in Anthropic's employment-legal plugin. They are a recent complaint, protected leave, protected class combined with timing, whistleblowing, thin documentation, a comparator problem, a contract or handbook promise, and exempt misclassification. Every flag in the plugin's configuration file must be checked, with these eight serving as the default. The pass through them is the high-risk flag scan, Step 2 of the termination-review skill, which describes it as "the most important step."